The Microsoft Azure Consumption Commitment, abbreviated MACC, applies to Claude models in Microsoft Foundry: those models are eligible for it. The condition is that the customer has a Microsoft Azure commitment. For such a customer, Claude usage in Microsoft Foundry counts toward the MACC. Anthropic describes this eligibility under the heading "Unified procurement" on its Claude in Microsoft Foundry page.